`anthropic::platforms::aws::Client` is the Rust SDK client for Claude Platform on AWS, the Anthropic-operated access to the Claude Developer Platform through AWS infrastructure. It becomes available when the `anthropic` crate is added with its `aws` feature, using `cargo add anthropic --features aws`. The client is created with `from_env()`:

```rust
let client = anthropic::platforms::aws::Client::from_env()?;
```